**Briefing: SK Telecom's fine-tuned Claude model for customer support**

**Subject.** SK Telecom is one of the largest telecommunications operators in South Korea. It trained a custom Claude model, drawing on its industry-specific expertise, to improve support workflows and enable better customer experiences.

**Context.** Anthropic featured the company in its July 10, 2024 announcement that Claude 3 Haiku, then described as its fastest and most cost-effective model, could be fine-tuned in preview in Amazon Bedrock. Fine-tuning creates a customized version of a model for a business's specialized tasks.

**Reported results.** Eric Davis, Vice President of SK Telecom's AI Tech Collaboration Group, gave two figures: "By customizing Claude, we've seen a 73% increase in positive feedback for our agents' responses and a 37% improvement in key performance indicators for telecommunications-related tasks." He said that embedding the fine-tuned model in support operations had measurably improved internal processes and overall customer satisfaction.

**What the model does.** By Davis's account, the fine-tuned model takes customer call logs and efficiently generates topics, action items and summaries from them. It also divides complex customer issues into manageable steps for better problem-solving.

**Data and safety terms of the Bedrock offering.** When customers fine-tune Claude 3 Haiku in Amazon Bedrock, their proprietary training data stays inside their own AWS environment. Anthropic also says that its fine-tuning technique keeps the low risk of harmful outputs that characterizes the Claude 3 model family.